Suppose a GitHub repository has Claude's Code Review service set to **Manual**, but one high-priority pull request should be reviewed as new commits are pushed. A single top-level comment covers it by starting a review now and subscribing that pull request to reviews on subsequent pushes. The command is `@claude review always`; plain `@claude review` runs once without subscribing. A fork's pull request is the exception, since it needs a separate `@claude review` comment each time.